By default a self-hosted Claude Managed Agents server accepts one shared credential, the server API key. A team that wants developers to work in the `ant` CLI as themselves can have them authenticate through its identity provider. The administrator's share of the work is to register an application with the provider and list it in the server's issuer entry under `auth.issuers`. Logging in and directing `ant` to the server's URL are left to each developer. This arrangement is called terminal login.